# Admin runbook: requests for more spend on a Claude apps gateway

**Request more** is a Claude Desktop button that lets users of a Claude apps gateway ask for a higher limit. It works in the app or through your own page.

## Enable in-app requests
Users need Claude Desktop 20.10192.0 or later and must be at or near their own weekly or monthly spend limit. Confirm that the gateway's version supports these requests, that its configuration sets `admin_groups`, and that `blocked_message` isn't set. Members of `admin_groups` don't get the button.

## Cover group budgets
From version 20.12914.0, a user can also ask when the shared budget of their group is used up, provided the gateway's version supports that. Put admins on this version as well. An older one presents the request as being about the user's own limit, and increasing that limit doesn't help.

## Handle the queue
Look in the app, since the gateway doesn't email anyone about a request. Members of `admin_groups` find the number of open requests next to **Apps gateway admin** in the account menu. Open that page, then raise the user's limit, raise the group's budget, or dismiss the request.

## Send users to your own page
Version 20.24353.0 or later supports an external request page.

1. Update devices first, because earlier versions don't recognize the key.
2. Set `usageLimitRequestUrl` to the address of your page.

When a user reaches a Claude apps gateway's spend limit or the token limit and has no way to ask for more in the app, a **Request more** button opens your page.